A freelancer starting a new chat bot for a small clinic's scheduling staff has all her code in one file and wants to split it sensibly before it grows.

The Zoom plugin's Team Chat samples reference gives a common folder layout for Zoom Team Chat sample apps:

```
sample-app/
├── routes/
│   ├── webhook.js           # Webhook handlers
│   └── oauth.js             # OAuth flows (if needed)
├── utils/
│   ├── zoom-api.js          # Zoom API wrappers
│   ├── auth.js              # Token management
│   └── validation.js        # Input validation
├── models/                  # Database models (if applicable)
├── views/                   # Frontend templates (if applicable)
├── server.js                # Express app
├── .env.example
└── package.json
```

Webhook handlers go in `routes/webhook.js`, with `routes/oauth.js` added only if OAuth flows are needed. Helpers sit in `utils/`: Zoom API wrappers, token management and input validation. The `models/` and `views/` folders appear if applicable, and `server.js` holds the Express app beside `.env.example` and `package.json`.